Before a biotech lab connects a Git repository of Claude add-ons, its tooling developer wants to check the repository's content. The same tool should also download copies of the add-ons already in use. It must never change anything, and the developer assumes the check needs a more powerful key.

One scope on an Enterprise Admin API key, `read:plugins`, is enough. In the Plugins API it grants every `GET` endpoint, archive downloads included, and it also grants marketplace validation even though validation uses `POST`. A marketplace is a container of plugins, the packages that extend Claude. The tool can call:

```text
GET  /v1/organizations/plugins/{plugin_id}/versions/{version}/content
POST /v1/organizations/plugin_marketplaces/validate_repository
POST /v1/organizations/plugin_marketplaces/validate_archive
```

The organization's primary owner creates the key in claude.ai. The API serves Claude Enterprise organizations only, excluding Claude Console organizations and any with HIPAA readiness enabled. Connecting the marketplace afterwards happens in claude.ai.